**We switch web search on only for some turns. Why did our cache hits fall?**

*We're building a research bot on the Claude API. To save money we add the web search tool only when the question looks like it needs fresh information. Since then our prompt cache hits have dropped. Are the two related?*

Yes. Enabling or disabling the web search tool between requests invalidates the system and messages caches. The prompt cache is a prefix hierarchy, `tools` → `system` → `messages`, and a change at one level invalidates that level and everything after it. Toggling web search takes effect at the system level, so your system prompt and conversation history both have to be reprocessed. Keeping web search in the same state across requests avoids this invalidation.